Fighting a vendor's payment claim would cost more than resolving it, and the general counsel of a restaurant group, Malik, is willing to talk as long as the company admits nothing. He asks how to open that conversation safely.

In Anthropic's claude-for-legal repository, the litigation-legal plugin's `/demand-received` skill lists this as Option C, the settlement response. It fits when early resolution is cheaper than litigation and the company is willing to discuss without admitting. The option carries requirements. The applicable settlement-communication rule has to be researched, which is FRE 408 in federal court or the state equivalent. The response has to be structured so that its substance, not just its label, qualifies as a compromise discussion. Care is also needed not to waive claims.

The next step is `/demand-intake` with this setting:

```
type: settlement-response
```